**Looking through a Plugin's versions with the Claude API**

Reviewing which versions a Plugin holds takes a `GET` request to its `versions` path, and the results start with the newest. Extending the path by a `{version}` segment narrows the request to a single version, either one identified by its ID or the newest that the Plugin has.

```http
GET /v1/organizations/plugins/{plugin_id}/versions
GET /v1/organizations/plugins/{plugin_id}/versions/{version}
```

The Claude API's beta reference calls these List Plugin Versions and Get Plugin Version.